A talent agency is setting up spend tracking for the first time and has an export of every booking code it uses. Its developer searches the Python SDK for a way to submit the whole file as allowed labels for claude.ai projects.

In Claude Enterprise project tags, the allowed codes are values on a tag key's list, where the tag key is the reporting category. The Admin API, in beta for eligible organizations, adds one value per request through `client.beta.organization.apps.project_tag_keys.values.create`, so the full export would take one call for each code.

The bulk route is in claude.ai. An owner can import a CSV file from the tags page at `https://claude.ai/admin-settings/tags`, which adds many values at once. The developer's job is to hand the codes to an owner for the initial load and keep the API call for codes that appear later. Imported values are visible to the whole organization and must hold nothing sensitive.